**Interim API Keys (Defense Access)**

Interim API Keys is the provision of Anthropic's Cyber Verification Program (CVP) that lets a Defense Access grant keep using API keys until the Cutoff Date, December 15, 2026. Each key must meet four conditions: stored in a secrets manager or password manager, assigned to a single person or workload, kept out of source code, and replaced at least every 7 days. Anthropic may limit the lifetime of these keys to 7 days, and from the Cutoff Date it may disable API keys on the Granted Workspace, the workspace with the grant.